**We have about 30 ticket intents. One big Claude prompt listing all of them is the right design, isn't it?**

At that size, consider another design. For ticket routing on the Claude API with 20 or more intent categories, Anthropic suggests a hierarchical classification system as an alternative to a single prompt. Such a system uses a mixture of classifiers: a broad one first, then narrower ones that refine its result.

The reason is prompt size. More classes call for more examples, and the growing set can make one prompt unwieldy. With your 30 intents split among several classifiers, each prompt can target its own part of the hierarchy. Expect a trade-off, because multiple classifiers can increase latency.